**Filling in the options column for a farm planning tool**

A crop-planning app for farm cooperatives calls Claude through a workspace on Anthropic-managed storage, the default arrangement, in which Anthropic stores encrypted copies of the workspace's prompts and responses. Its developer is drafting a configuration sheet and needs to list what can be adjusted without moving storage.

On Claude Platform, those adjustments come from Enterprise Data Controls, which offers two of them. One is encrypting the data with a customer-managed key, held in the organization's own key management service. The other is switching off Anthropic Human Review. Either choice can turn on Access Transparency, so the sheet should note that beside both rows.

Access comes from accepting the EFS and Enterprise Data Controls terms. The workspace still isn't on Enterprise Frontier Safeguards (EFS, in beta), which requires the organization's own bucket.